Whether to drop the three sampling parameters turns on one question: does this output need to be marked? If it does, requests to Claude Haiku 4.5, Claude Sonnet 4.5, Claude Sonnet 4.6, Claude Opus 4.5, Claude Opus 4.6, or Claude Opus 3 (model access on request) go out with no `temperature`, no `top_p`, and no `top_k`. The instruction exists to preserve Anthropic's text watermark, and needing that watermark is the condition under which it holds.